**Q: Our quality and planning exports only carry dates, so surely Claude for Manufacturing can lump them into one row of the Source clocks table?**

The plugin's `onboarding` skill forbids that. In its time configuration report, the Source clocks table has one row per source, each with its own timezone and zone-aware flag. Every export file gets a row (MES production, MES downtime, historian, quality, planning), and so does every live connector (the ERP, a CMMS connector), following the template in `reference/config-profile.md`. The skill tells Claude never to merge sources into a shared "date-only" row, and gives the reason: "the row a source is missing from is the one whose clock nobody checked." Your quality and planning exports each get a separate row.